**Q: Need the compatibility picture for Claude Managed Agents memory stores: which clouds, which model IDs?**

Memory stores, which give agents persistent memory across sessions, are in beta on four platforms: the Claude API, Amazon Bedrock, Claude Platform on AWS and Claude Models on Google Cloud (Anthropic managed). The last two don't support them for sessions on self-hosted environments.

The supported models are:

- Haiku: `claude-haiku-4-5-20251001`, `claude-haiku-5-5`
- Sonnet: `claude-sonnet-4-6`, `claude-sonnet-5`, `claude-sonnet-5-5`, `claude-sonnet-5-6`
- Opus: `claude-opus-4-5-20251101`, `claude-opus-4-6`, `claude-opus-4-7`, `claude-opus-4-8`, `claude-opus-5`, `claude-opus-5-5`, `claude-opus-5-6`
- Mythos: `claude-mythos-preview`, `claude-mythos-5`, `claude-mythos-5-1`, `claude-mythos-5-2`
- Fable: `claude-fable-5`, `claude-fable-5-1`, `claude-fable-5-2`